The shared rate limit of the Compliance API is one budget of 600 requests per minute across all `/v1/compliance/*` endpoints. It is counted for each parent organization, the top-level container of a Claude Enterprise tenant, or for each organization in the case of a standalone Claude Console organization (one with no parent). Local session endpoints count against this budget alone. Remote session endpoints carry a second request budget on top of it.